Popping out a pane in the Code tab of the Claude Desktop app moves that pane, such as the diff or the terminal, into its own window. This lets you work across screens. Claude keeps working in the main window while the pane is separate, and you can dock the pane back when you're done with it.